Streaming is the rule for replies in self-hosted Claude Managed Agents, so assume that a server streams until two conditions are both confirmed. First, the server must use a particular provider. Second, that provider's `streaming` setting must be off, either by choice or by default, as with the `bedrock-invoke` and `vertex-raw-predict` formats. The provider in question is `gateway`, and a server on a different provider always streams.